# Can your organization move its Claude Design work? A guide by data configuration

The standalone Claude Design site at claude.ai/design closes on December 14, 2026. A project moved from there into Claude becomes an artifact. Four organization-level data settings change what that move involves.

**Customer-managed encryption keys (CMEK).** All move options are open: a single project, a list of projects, design systems, or everything in one pass. The standalone site has no CMEK support, so data still held there might not be encrypted under the organization's key. After a project moves, CMEK covers it just as it covers an artifact created in Claude.

**HIPAA-ready configuration.** Projects can move after an owner turns on both Artifacts and Design. Design systems move only when an Owner or Primary Owner uses "Move everything." The Business Associate Agreement (BAA) does not extend to moved projects or moved design systems, so protected health information (PHI) must stay out of them.

**Zero data retention (ZDR) for Claude Code.** Projects can move once an owner turns on artifacts, but ZDR does not cover artifacts. An organization that keeps artifacts off should download its projects before the standalone site closes.

**A retention period that covers artifacts.** A project or design system that moves to Claude, or that has moved already, can be permanently deleted if nobody opens it for the length of the period. Counting begins on the day of the move and starts over whenever someone opens or edits the artifact.

| Setting | Needed before moving | Main warning |
|---|---|---|
| CMEK | Artifacts on, as for any Team or Enterprise organization | Standalone data may not be under your key |
| HIPAA-ready | Artifacts and Design on | No BAA coverage; no PHI |
| ZDR for Claude Code | Artifacts on | Artifacts fall outside ZDR |